**What part do user profile IDs play when offering ZDR on Claude?**

*Brand new to this. Is the ID the thing that grants it?*

The ID is a prerequisite, and it grants nothing. To offer zero data retention (ZDR) to your customers ("end customers"), you send a user profile ID on the Claude requests made for those customers. Getting there takes three steps: create user profiles, attribute requests to them, and then check your traffic. If you reach Claude through a cloud platform, also check what has to be linked first.

Eligibility is a separate matter. On the models that your terms cover, ZDR goes only to eligible business customers. An end customer can have a user profile, with the ID on every request, and still not qualify.